An on-call engineer sees Claude API calls failing with HTTP 500 and confirms that the service has already retried them several times with exponentially growing delays. The errors continue. A 500 (`api_error`) stems from a temporary Anthropic service issue or a bug in API processing, so the cause lies on Anthropic's side. With backoff exhausted and the failures persisting, the engineer's next stop is status.anthropic.com.